**The signed BAA governs both HIPAA setup paths**

The signed Business Associate Agreement (BAA) is the official source of truth for which Claude API features are covered under HIPAA readiness. It holds that role however the organization was set up: self-serve in the Claude Console with Anthropic's standard BAA, or through the Anthropic sales team with a negotiated or custom BAA, where Anthropic executes the agreement and enables HIPAA readiness. Check it before sending protected health information (PHI) through any feature.